With one afternoon to check a long draft, a senior analyst has to decide which parts deserve his closest reading. The draft follows Task 5 (Report Assembly) of the initiating-coverage skill, which belongs to the equity-research plugin in Anthropic's anthropics/financial-services repository. The word-count table in Task 5 flags exactly two report sections as critical. Projection Assumptions has a minimum of 2,000 words and a target of 3,000. Scenario Analysis has a minimum of 1,500 words and a target of 2,000. These are also the two highest minimums in the table. The instructions say that Projection Assumptions must be extremely detailed, going product by product and region by region, and that Scenario Analysis must have specific parameters for each of the Bull, Base and Bear cases. He can start by counting words in those two and looking for that detail.